Marco's dashboard shows correct commit counts for Claude Code users but leaves the column for lines written empty. His code looks for the added lines directly on the metrics object, and they sit one level deeper. In the Claude API's Claude Code Usage Report (`GET /v1/organizations/usage_report/claude_code`, returning `BetaClaudeCodeUsageReport`), each record's productivity figures are in `core_metrics`:

```json
"core_metrics": {
  "commits_by_claude_code": 8,
  "lines_of_code": {
    "added": 342,
    "removed": 128
  },
  "num_sessions": 15,
  "pull_requests_by_claude_code": 2
}
```

The paths he needs are `core_metrics.lines_of_code.added` and `core_metrics.lines_of_code.removed`, which total the lines that Claude Code added and removed across all files. The other three values are plain numbers on `core_metrics` itself. They count git commits made through Claude Code's commit functionality, distinct sessions started by this actor, and pull requests made through its PR functionality.